**Q: Could someone walk me through what "read before you write" looks like in practice when Claude edits code? I learn better from a concrete case.**

Take a request to add an `/items` route to a Python file. Claude doesn't start by writing code. It first reads the existing `main.py`, 31 lines in this example, to understand how the file is structured. Only after that does it update the file, with 5 additions that define a `get_items` function. The order is what makes the edit safe: because Claude has seen the current code, it can make the requested change without breaking functionality that already exists. Agents you build with Claude should follow the same sequence whenever they modify files.